**I assumed a ZDR arrangement covers everything on the Claude API. What happens to the Skill files I upload and the data from running them?**

That assumption doesn't hold for Agent Skills. The feature sits outside ZDR, short for zero data retention, so such an arrangement doesn't cover it. Two kinds of data are kept instead: Skill definitions, and the execution data from running Skills. Both are retained according to Anthropic's standard data retention policy.

A Skill packages instructions, metadata, and optional resources such as scripts and templates. When you decide what to put in that package and what to process with it, plan around the standard policy and not around ZDR terms.